**The chat preview of a Claude spreadsheet**

The chat preview of a comparison spreadsheet created by Claude shows only its basic structure. The Excel file itself holds more: proper formatting, color-coding that makes the comparison easy to scan, and notes in cells that highlight concerns. A user reviewing a vendor comparison should therefore download the spreadsheet and open it to see the complete version instead of relying on what appears in the conversation.